**What a server needs before Zoom can deliver webhooks to it**

A response within 3 seconds, a public URL, HTTPS, a real domain name and a CA-issued certificate are the conditions for receiving Zoom webhooks in deployment. A plain HTTP address does not work, since Zoom sends to HTTPS endpoints only, and an IP address cannot replace a fully qualified domain name. The connection must use TLS 1.2 or later, with a valid certificate from a Certificate Authority. These five items form the deployment requirements list in the webhook server example of the partner-built Zoom plugin.